**Does the API rewrite or re-summarize the messages that come after a compaction block?**

It leaves them alone. When a conversation continues from an on-demand `compaction` block (Claude API beta, header `compact-2026-09-04`), the API puts the summary where the block stands and passes each later message to Claude unchanged.

Timing is where this matters. Suppose the compaction request ended on a user question, and Claude's answer arrived while the summary was being written. The summary doesn't cover that answer, so it goes right after the block. Your `messages` then run: an `assistant` message holding the block, an `assistant` message with the answer, then the next `user` turn. Consecutive `assistant` messages are acceptable here because the block still comes first. Compaction in the background builds on this same rule.